An agent in Claude Managed Agents (beta), or a workflow program that it writes, can define the agents it hands work to. The setting that governs this is `inline_agents`, which exists under both `subagents` and `workflows`. Specifying only the type, as below, leaves `subagents`, `workflows`, and each one's `inline_agents` enabled, since those are the defaults of `multiagent_20261001`. That type cannot be used on Amazon Bedrock.

```json
{
  "multiagent": { "type": "multiagent_20261001" }
}
```